`~~project tracker` is the placeholder for a connected project tracker in the `/debug` skill of Anthropic's Engineering plugin, found in the knowledge-work-plugins repository. If a tracker is connected, the skill tells Claude to search it for related bug reports or known issues. It further tells Claude to create a ticket for the fix once that fix has been identified.